# Design note: what may follow a Claude Tag command word

A command in Claude Tag, Claude's Slack integration, is `@Claude` followed immediately by an exact word that starts with `!`. A match runs a fixed action in place of a normal turn. Each command has its own rule for trailing text, and breaking the rule can turn the message into an ordinary prompt.

**`!fast` accepts `on`, `off`, or nothing.** Alone or with `on`, it enables fast mode, which delivers output faster at a higher cost per token. With `off`, speed returns to standard. A message like `@Claude !fast please` matches neither form, so Claude treats it as a regular prompt.

**`!feedback` accepts free text.** It opens a Slack form for sending feedback on Claude Tag to the team that builds it, plus a note on what the report includes. Trailing words are placed in the form as an editable draft:

```text
@Claude !feedback the channel summary skipped the pinned thread
```

**`!scheduled` accepts at most one word.** By itself, it gets a reply in the thread listing the channel's routines, which are the scheduled jobs, watched channels, and other standing work Claude runs there. Routines from other channels are not included. The earlier name `!routines` behaves identically. What comes after the command produces one of three outcomes:

| After `!scheduled` | Result |
| :- | :- |
| A channel mention or ID | That channel's routines, if you are a member and it belongs to your organization |
| One word that is neither | Instructions on using the command |
| Two or more words | An ordinary prompt that starts a normal turn |